Each hackathon at a fintech company costs its platform engineer an afternoon of clicking. The company builds on the Claude API in a Claude Console organization, and every event means a separate space per team, participants to sort out, and keys to tidy up afterward.

All three chores belong to the Admin API, which manages a Claude Console organization's members, workspaces and Developer API keys from code. Members are the people in the organization. A workspace is where a request to Claude runs, and one that is added can have its own members and its own spend and rate limits. Developer API keys call Claude in one workspace or several.

The engineer first obtains a credential, such as a Console Admin API key. That key manages the whole organization, and only admins create it. A setup script then uses the Admin API to handle the event's workspaces, members and keys.